Nine tools come with one Claude marketplace connector built for working with Figma. Six of their names begin with `get_`: `get_design_context`, `get_screenshot`, `get_metadata`, `get_variable_defs`, `get_code_connect_map` and `get_figjam`. The remaining three are `generate_diagram`, `create_design_system_rules` and `whoami`. Together they make up the tool list of the Figma MCP server, which Claude users add as the Figma connector.